**GPLv3 section 2: works that are not conveyed, and sublicensing**

Section 2 of the GNU General Public License v3.0 lets a licensee make, run and propagate covered works that they do not convey, without conditions, so long as their license otherwise remains in force. A covered work is the unmodified Program or a work based on it, and to convey means to propagate a work in a way that enables other parties to make or receive copies. Section 2 also states: "Sublicensing is not allowed; section 10 makes it unnecessary." The license is reproduced in THIRD_PARTY_NOTICES.md of anthropics/skills for FFmpeg 7.0.2.